A docketing specialist has a newly granted design registration on her desk and wants to gather everything needed before she starts entering it for tracking. The command is `/ip-legal:portfolio --add`, Mode 3 of the portfolio skill in the ip-legal plugin of Anthropic's claude-for-legal repository. It adds a single asset interactively and asks for ten items:

1. Type: trademark, patent, copyright, design or domain
2. Jurisdiction
3. Mark or title, or invention name
4. Record owner
5. Key dates, depending on type: filing, registration, grant, priority, expiration
6. Numbers
7. Classes or claims count
8. Whether the IP management system tracks it under a docket ID
9. Outside counsel or foreign associate, if any
10. Business owner, meaning who the asset matters to

With the certificate and those details at hand, she can answer each question in turn.